**Filtering spend and usage by Claude Science or Claude Meetings in Java**

Narrowing a report to Claude Science became possible in Anthropic Java SDK 3.25.0 on 2026-12-18, and narrowing it to Claude Meetings in 3.22.0 on 2026-12-14. Both are options in the product filter of the usage and cost reports. The 3.22.0 release gave those reports chat and session tags too, and Project tag keys received a new field in it, `allow_on_chats_and_sessions`.